A junior developer is porting an insurance record from C to Java and wonders whether to copy the field types one for one. Illustrative code in Anthropic's Code Modernization Playbook shows a translation facilitated by Claude Code that changes them.

The C `ClaimRecord` struct holds amounts as `double`, and status codes are characters set with `#define`:

```c
#define APPROVED 'A'
#define DENIED 'D'
#define PENDING 'P'
```

The Java version begins like this:

```java
@Service
@Transactional
public class ClaimProcessingService {

  @Data
  @Builder
  public static class ClaimRecord {
    private Long claimId;
    private String policyNumber;
    private BigDecimal claimAmount;
    private BigDecimal deductible;
    private BigDecimal coverageLimit;
    private ClaimStatus approvalStatus;
  }
```

Monetary amounts become `BigDecimal`, and the status gets a `ClaimStatus` type. The record sits inside `ClaimProcessingService`, annotated `@Service` and `@Transactional`, and carries `@Data` and `@Builder` itself. The playbook labels this a "Migrated Java implementation with modern patterns."